**Worked example: finishing a database migration plugin**

A user runs `/plugin-dev:create-plugin`, the guided workflow in Anthropic's plugin-dev plugin for Claude Code, with the request "Create a plugin for managing database migrations". The component plan has four skills (migration best practices, create-migration, run-migrations and rollback), one agent (migration-validator) and one MCP (Model Context Protocol) integration for the database connection. The last two phases would run as follows.

In Phase 7, Claude shows how to load the plugin locally:

```bash
cc --plugin-dir /path/to/plugin-name
```

For project testing, the user could instead copy it to `.claude-plugin/`.

The user then works through the verification checklist. Skills should load when triggered, any user-invoked skills should show up in `/help` and execute correctly, and migration-validator should trigger on appropriate scenarios. Because this plugin has an MCP component, the item "MCP servers connect" applies, and `/mcp` verifies the server and its tools. The plan includes no hooks or settings, so those two conditional items drop out. Had hooks been included, `claude --debug` would reveal their execution.

In Phase 8, suppose the user wants to publish. Claude explains how to add an entry to marketplace.json, assists with the marketplace description, and suggests a category and tags.

Claude closes by marking every todo complete and writing a summary. It names the plugin and its purpose, counts the components, describes the key files, and gives the total file count and structure. The next steps cover testing recommendations, marketplace publishing if desired, and iteration based on usage. Claude may also suggest extra components, integration opportunities or testing strategies, though that step is optional.